A network engineer wants to watch the requests that the Claude panel in Word makes. Her laptop runs Windows 11 with current Microsoft 365, and she asks which settings to change first.

If Office is using WebView2, the Chromium-based embedded browser that is the common case on Windows, there are no settings to change. The debug command of Anthropic's claude-for-msft-365-install plugin says to right-click inside the Claude Office add-in's task pane and choose **Inspect**: "That's it, no gates." The word "gates" refers to the three settings that macOS requires for the same job.

Should the right-click menu not show Inspect, she installs **Microsoft Edge DevTools Preview** from the Microsoft Store. That tool lists all attachable WebView2 targets, including Office add-ins. She launches it, finds the add-in's URL in the target list and clicks to attach.